Information can be misinterpreted when it is read without its full context, and going back to the original content helps a user spot where that might happen. The habit matters for answers that Claude builds from web search results, since how good those answers are depends on the underlying websites Claude references. Those websites are Claude's cited sources, and Anthropic advises users to check them.